**I tried to switch models in Claude Code and got refused. Is this my admin's doing or something else?**

It could be either, and the message shows which. Two request errors point to your organization's settings:

```
Model ... is restricted by your organization's settings
Model ... is not available. Your organization restricts model selection.
```

A third points to a hook named PreModelSwitch:

```
Model switch ... blocked by a PreModelSwitch hook
```

With either of the first two, the model you chose is blocked by an organization restriction. With the third, a PreModelSwitch hook stopped the switch, so that hook is what to examine. These messages apply in the CLI, the Desktop app and cloud sessions alike.